**What's the minimum prompt size for prompt caching on the Haiku models? Same for 4.5 and 5.5?**

The two differ by a factor of eight. A prompt must reach the model's minimum cacheable prompt length before it can be cached, and that minimum is 4,096 tokens on Claude Haiku 4.5 and 512 tokens on Claude Haiku 5.5. A 2,000-token prompt therefore clears the bar on Claude Haiku 5.5 and misses it on Claude Haiku 4.5.

The higher threshold showed up in practice. When Anthropic ran 79 scripted agent tasks as Claude Managed Agents sessions in October 2026, 80% of Claude Haiku 4.5's requests went uncached, and every one of those had a prompt of about 4,100 tokens or fewer.